To move context from another AI provider into Claude, a user pastes text twice. The first paste goes into a chat with the other provider, whichever one it is, and consists of a prompt supplied by Anthropic. The second goes into Claude's memory settings and consists of the results that came back from that chat. Once those results are in place, Claude's memory gets updated with them. These two steps make up the memory import described at claude.com/import-memory.